# Worked Example: A Document Q&A Agent That Delegates Its Reading

A document Q&A agent on Claude Managed Agents (beta) answers one question at a time, but some questions require reading many files. The agent can hand that reading to copies of itself. In the Python SDK, the roster of agents available for delegation holds only `self`, and dynamic workflows are switched off:

```python
agent = client.beta.agents.create(
    name="Document Q&A",
    model="claude-opus-5-6",
    system="Answer one question at a time. When a question needs many files read, delegate the reading to copies of yourself, one self-contained task per copy, then work out the answer yourself. Check your own work before you reply.",
    tools=[{"type": "agent_toolset_20260401",
            "default_config": {"permission_policy": {"type": "auto"}}}],
    multiagent={"type": "multiagent_20261001",
                "subagents": {"type": "enabled", "predefined_agents": [{"type": "self"}]},
                "workflows": {"type": "disabled"}},
)
```

The `system` prompt deliberately has no sentence about starting a workflow run. Each copy reads in its own thread, a context-isolated event stream that begins with a fresh context window. The threads run in parallel in one container, and only their reports return, which keeps the delegating agent's context small.

Three variations affect the design differently:

- **A question spans hundreds of documents.** This is the only case where a single question keeps workflows on.
- **The user asks for a team of specialists or helpers.** Workflows remain enabled even if the team processes one item at a time, because the disabled setting is an exception for one agent delegating reading to itself.
- **The agent consults an advisor mid-turn.** That is a separate choice, and it does not count as an extra checking pass over the answer.